**Stating the count first**

The Claude for Manufacturing `daily-production-report` skill has Claude report a count immediately after reading a floor plan, ahead of anything else. The count covers machines, unlabeled shapes and areas, as in the skill's example: "I read 23 machines and 4 unlabeled shapes, in 5 areas." With that line the user can tell at a glance whether a machine was missed. If the number differs from what the plant expects, that mismatch is the first thing to check.